**Briefing: the Dx Reporting plugin for Claude**

Dx Reporting is a plugin in the Claude marketplace for developers who work with DevExpress XtraReports. It supplies skills for .NET, ASP.NET Core, Blazor, WinForms and WPF, along with Visual Studio designer code patterns.

*Scope.* According to its marketplace listing, the plugin covers creating reports at runtime, integrating report viewers and designers on the web and on the desktop, and making safe edits to `*.Designer.cs` files. The listing also names report storage, customization and export, with PDF, XLSX and DOCX among the output formats.

*Contents.* The plugin has three kinds of parts: a connector, six skills and an agent.

- The connector is called Dxdocs, and it connects to api.devexpress.com.
- Two skills address web frameworks: `devexpress-reports-aspnetcore` and `devexpress-reports-blazor`.
- Two skills address desktop frameworks: `devexpress-reports-winforms` and `devexpress-reports-wpf`.
- One skill, `devexpress-reports-core`, deals with the XtraReports runtime API.
- One skill, `devexpress-visual-studio-rider-report-design`, deals with report layout code in Visual Studio and JetBrains Rider.
- The single agent is named DevExpress Report Designer Expert.

*How the parts line up.* Four of the six skills carry the name of the application framework that hosts a report viewer or designer. The other two concern the report itself, one through code written against the runtime API and the other through the layout code kept in designer files.